**Decision guide: which observability skill in the Bitmovin plugin for Claude fits the task?**

Three skills in the Bitmovin plugin, listed in the Claude plugin marketplace, deal with Bitmovin Observability and Analytics. The choice among them depends on what is being asked for.

**Is the goal to add tracking to a player?** Use `bitmovin-observability-collector-integration`. This skill integrates the Bitmovin Observability (Analytics) collector into a video player, and its description says it applies to "any video player on any platform." Developers who want to add Bitmovin Analytics / Observability tracking are its intended users.

**Is the goal a picture of how ads are doing?** Use `bitmovin-observability-ad-report`. Its output is a snapshot-style ad operations report for a Bitmovin Analytics license. Requests that call for it include these phrases:

- "ad ops report"
- "ad health check"
- "ad funnel"
- "weekly ad review"
- "VAST error breakdown"

**Is the goal to learn why a number changed?** Use `bitmovin-observability-root-cause-analysis`. It carries out root-cause analysis on a video QoE (quality of experience) metric that moved. The metrics it names are startup time, rebuffer ratio, error rate, bitrate and video-start-failures. For this analysis it uses the Bitmovin Observability MCP, where MCP stands for Model Context Protocol.

A request for a weekly review of ads therefore points to the ad report skill, a question about a jump in error rate points to root-cause analysis, and a request to wire tracking into a player points to collector integration.